`409` has two distinct meanings on `POST /v1/organizations/plugins/{plugin_id}/versions` in the Claude Enterprise Plugins API, and the `error_code` separates them. With no `error_code`, another upload or a served-version change is still running on the same plugin, so retry shortly. With `skill_name_taken`, the plugin is in the library marketplace and the version adds a skill that shares its name with an organization skill. Rename the skill, or remove the organization skill in claude.ai.